Someone who has a static document and wants respondents to type answers, tick boxes and pick from lists right in a PDF reader needs an interactive PDF form. Building one involves text fields, checkboxes, drop-down menus, clickable links and sometimes a layout that runs across several pages. That technical work can be handed to Claude, which designs and builds the form while the user supplies the list of information to gather.